**Testing a flag or a limit in bash**

To check an on/off flag from a Claude Code plugin's `.local.md` settings file, a bash script compares it as a string, as in `[[ "$ENABLED" == "true" ]]`. A limit is compared as a number, as in `[[ $MAX -gt 100 ]]`. Both values are pulled from the extracted YAML frontmatter by matching the line with `grep` and removing the key with `sed`, with no step for stripping quotes:

```bash
MAX=$(echo "$FRONTMATTER" | grep '^max_value:' | sed 's/max_value: *//')
```

These are the boolean and numeric parsing techniques in Anthropic's `plugin-settings` skill.